**When the parts don't add up to the total**

Nadia in finance operations adds up the cost of every thread in an agent session and gets a figure different from the session's own total. She has opened a bug against the engineering team's export.

The difference is expected in Managed Agents, a beta of the Claude API. A session thread's `usage.list_cost` is its cumulative cost across all turns, priced at public list rates, and it is absent until cost tracking is available for that thread. Per-thread costs do not sum exactly to the session's `usage.list_cost` for two reasons: each figure is rounded to the nearest cent independently, and the session figure additionally includes session runtime.

The session figure is authoritative, and it is what a budget is enforced against. Nadia should use the session's `usage.list_cost` when comparing spending with a budget and treat thread figures as a breakdown.